**How to bring Claude Enterprise into a security platform you already run**

Integrations built on the Claude Compliance API send Claude activity into the dashboards and workflows that a team uses for its other applications.

1. **Enable the API.** Only the Primary Owner of the Claude Enterprise organization can turn on the Compliance API, from Organization settings > API.
2. **Create an access key.** Click "+Create key" under Keys on that page. The Primary Owner can create a key covering every linked organization, while Owners can create keys limited to their own organization.
3. **Connect the platform**, matching it to what you already operate:

- With **Mimecast**, the Governance, Compliance & Insights (GCI) platform places Claude Enterprise conversations in the experience already used for email and collaboration data. No new interface or workflow is required.
- With **Microsoft Purview**, insights from the Claude activity feed and chat conversations support Data Security Posture Management and Audit. Activity visibility spans Claude Enterprise and Claude Platform, and Claude Enterprise users get the visibility that Purview gives Copilot and the wider Microsoft AI ecosystem.
- With **Netskope One**, Claude Enterprise connects to the platform's AI security features, covering visibility of assets, identities, and activity, plus policy enforcement, data security, and posture management. This integration is in private preview.
- With **Orca Security**, the unified platform gains a view of Claude Enterprise identities, access, AI workspaces, and their sensitive data, for surfacing risk, enforcing least privilege, and tracking compliance.
- With **Obsidian Security**, posture and activity from the Compliance API are normalized with data from 200+ other applications, supporting continuous governance, drift detection, and threat investigation.